**I'm writing failure tests for a TypeScript client that talks to Claude. Which errors should I expect for each kind of network trouble?**

Plan four cases.

- **Client timeout** (the SDK stopped waiting): expect `Anthropic.APIConnectionTimeoutError`.
- **Any connection failure before a response arrives:** expect `Anthropic.APIConnectionError`. This class includes the timeout above, so check for the timeout class first if you treat it differently.
- **Mid-stream drop with `client.messages.stream()`:** expect `AnthropicError`.
- **Mid-stream drop with `stream: true`:** expect the runtime's own error, such as `TypeError`.

The last two cases are the same event on the wire, and the way you started the stream decides which error you see. `APIError` doesn't catch a dropped stream, so a handler built on it alone fails both of those tests.